An LLM gateway may cap context below the model's native window and phrase the resulting `400` in its own words, for example `prompt token count of N exceeds the limit of M`. If Claude Code can't identify the rewritten message as a too-long error, no automatic compaction and retry happens, and the session has to be rescued by hand. Go back to the first prompt that triggered the error and restore the conversation there using `/rewind`, then empty the input and compact with `/compact`. Should compaction fail as well, use `/rewind` to go back to an earlier point.